Late in the day, Marcus, an investment banking analyst, tries to bundle the PDF-editing instructions he wrote for Claude. The terminal prints a list of errors, and when he looks for the finished file he finds nothing.

This is the expected behavior of `package_skill.py`, the packaging script of the skill-creator skill in Anthropic's anthropics/financial-services GitHub repository. The script validates a skill, meaning a folder with a SKILL.md file and optional resources, before it builds a distributable .skill file. When validation fails, it reports the errors and exits without creating a package.

Marcus reads the reported errors and fixes them. The checks cover frontmatter format and required fields, naming conventions and directory structure, description completeness and quality, and file organization and resource references. He then runs the same command again:

```bash
scripts/package_skill.py <path/to/skill-folder>
```